**Where is Claude Design in the desktop app?**

Look in the sidebar. Anthropic's June 17, 2026 update gave Claude Design a new home in the sidebar of the Claude desktop app. Whether the feature is turned on depends on your plan. As of that date Claude Design was in beta on paid plans, on by default for Pro, Max, Ultra and Team, and off by default for Enterprise until an admin turns it on. The sidebar placement arrived in the same update that made Claude Design keep to a user's design system across projects and allowed direct editing on the canvas.